**Trimming an agent's tool list before moving to 0.20.0**

Giving an agent every tool its MCP (Model Context Protocol) servers offer became riskier with self-hosted Claude Managed Agents 0.20.0. Model requests can grow and cost more, and one that no longer fits the context window brings the session to an end. Restricting the agent to the tools it requires addresses both problems. The growth comes from MCP tool input schemas, of which a request can now include up to 256 KiB more.